For the second time this week, Priya's coding agent has bumped a dependency version that her platform team owns. She wonders whether to correct it in chat again or write the correction down, and worries the instructions file is already growing long.

Anthropic's AI-native SDLC playbook offers a working rule for CLAUDE.md, the file Claude reads when a session begins: once Claude has made the same mistake twice, the correction belongs in the file. The playbook's sample file has a section for exactly this:

```
## Things Claude gets wrong
- Do not bump dependency versions; the platform team owns them.
```

On length, the playbook says to hold CLAUDE.md to less than a page. Claude takes in the whole file at the start of each session, so an outdated line uses up context and gives nothing back. Priya adds the line and deletes stale ones.